**How can I log which tools the MCP server exposed and still print Claude's reply?**

Both are in `response.content`, as different block types. When you add an MCP connector server mid-conversation (a Claude Messages API beta using `inline-tools-2026-09-15` and one `mcp-client` header), the response begins with an `mcp_tool_listing` block for each server whose tool list the API fetched. That makes `content[0]` a trap if you expect text there. Branch on `type` instead, as in this Python SDK loop:

```python
for block in response.content:
    match block.type:
        case "mcp_tool_listing":
            print(block.mcp_server_name, [tool.name for tool in block.tools])
        case "text":
            print(block.text)
```

Listing blocks give you `mcp_server_name` and `tools`, while the reply itself is in `text` blocks.